An empty or short list of targets from the beta Claude Tag API doesn't prove that a Bundle, a named set of access such as connectors and repositories, is attached nowhere else. Targets report channel and workspace attachments only, so an attachment made at the organization-wide level is invisible there. That level is called the Slack defaults, and auditors in Claude Enterprise organizations, the only ones with access to this API, confirm such attachments in claude.ai.